**Q: Has anyone tested whether the Claude API skill's `cost-optimize` and `hillclimb` commands deliver? I'm skeptical.**

Anthropic tested them on tau2-bench retail, on earlier models, with mixed results. The prompt cache breakpoints produced by `cost-optimize` lowered cost per task, and the pass rate fell by less than identical runs differ from each other.

The first `hillclimb` search, starting from Claude Opus 5, saved by lowering effort and moving down a tier: Sonnet 5 at `low` was 61% cheaper within 2 points. Its prompt edits brought no durable gain. The pass rate stayed inside the preset band by a fraction of a task but ended below the stricter floor the search used for its own verdicts. A second search, begun from the lower-cost model at default effort, kept nothing.